**The monitoring sidebar in the MCP Inspector web client**

The monitoring sidebar is a resizable right-hand column in the MCP Inspector web client. It appears when the monitor group (the Tasks, Logs, Protocol, Network and Console tabs) is pinned, which removes those tabs from the tab bar. Dragging its edge resizes it from 480 to 720 pixels; on narrower windows the upper bound shrinks so the main area keeps at least 768 pixels. Column width and the selected monitor tab persist across reloads. Each panel keeps a compact filter in its header, while sort, Refresh, Clear and Export move into a More actions overflow menu.